**Q: How do I tell custom roles from Anthropic's own? Can I just say anything not built-in is custom?**

Check the `source` field, but skip that shortcut. Each role returned by the Claude API's List RBAC Roles endpoint (`GET /v1/organizations/rbac_roles`, Claude Enterprise organizations only) has a `source` object: `{"type": "built_in"}` for a built-in role or `{"type": "custom"}` for a custom one. More values of `type` may be added, so code should not treat every role that isn't `built_in` as `custom`. Test each value explicitly, as in this Python applied to one parsed role:

```python
source_type = role["source"]["type"]
if source_type == "built_in":
    kind = "built-in"
elif source_type == "custom":
    kind = "custom"
else:
    kind = "unrecognized"
```